Preventing infusion reactions or nausea is the kind of reason a protocol gives for pre-medications such as corticosteroids, antiemetics, antipyretics and antihistamines. When they are required, each one is written out with its name, dose, route, timing relative to the study intervention and rationale. Expected toxicities are handled by a second list, supportive care medications, which covers growth factors like G-CSF and erythropoietin and prophylactic antiviral, antifungal or PCP treatment, together with criteria for their use. Both lists come from the instructions Claude follows in Step 3 of the clinical-trial-protocol skill in Anthropic's anthropics/healthcare repository.